**Quoting make-to-order work in Claude for Manufacturing**

Claude for Manufacturing is a plugin in the anthropics/claude-plugins-official repository on GitHub. Its twelve skills cover plant work such as quoting make-to-order jobs, writing nonconformances and 8Ds, diagnosing breakdowns and reporting the morning numbers. The README describes it as a reference implementation that is not actively maintained or monitored, does not accept contributions and is provided as is, without warranty. According to the same README, eleven of the twelve skills work with no connectors and run on scheduled exports, such as a folder of CSVs.

One of the twelve is `quote-build`, which produces the quote for a make-to-order job. It works from the intake form, comparable prior jobs and cost history, and it traces every number to where that number came from. The skill is meant for requests such as "build the quote," "price this job," "what should we charge," "quote this RFQ," or "the customer came back on price." An RFQ is a request for quotation.

The skill describes pricing as two acts: building up a cost, then applying commercial judgment. Every job is priced fresh, and for that reason the skill calls quoting "skilled, slow, expert work" and says the estimator is usually the bottleneck.

Its first stated rule is that "The cost basis is shown, always." The cost basis is the account of where each part of the price came from. The skill's own illustration contrasts two statements. A quote that says only $14,720 is useless. A quote that says "$14,720, of which $6,100 is material at the price we paid on PO-8841 in June, plus 8% scrap" is defensible.